A developer maintaining a university help desk bot has a dispatcher that only passes questions to specialists and never replies itself. She is drafting tickets and asks whether teaching the dispatcher to answer needs its own ticket, ahead of everything else.

Under the plan that Anthropic's single-agent-loop-kit produces, that work is bundled with another change. The first fold also turns the router into the main agent, which may now answer and call tools itself, and that is part of the same change.

A fold turns a subagent into a skill, tools, or both, in the main agent. The router is the agent given the verdict `main` in the audit, because it is what becomes the single loop. In the Worklist of `single-loop/PLAN.md`, folds come after merges and before as-tool changes, so the router's new role arrives with the first item in the fold group.